About 7 years, or exactly 2,555 days, is the default time before Safety Case files, Safety Notice files and your response files expire from an Amazon S3 Case bucket in Enterprise Frontier Safeguards (beta). That period applies to `review-cases/`, `review-notices/` and `review-responses/`. Copies of the messages under investigation last far less: up to 30 days. These are the Transcripts in `transcripts/flagged/`, and a team that wants one for longer has to copy it to storage elsewhere before it expires.